**Getting the final answer from a background workflow**

Code that stops at the first result of a Claude Code dynamic workflow captures the launch turn, not the finished work. A workflow started from the Python Agent SDK (0.2.90 or later) spans two turns: one in which Claude starts the background script, and a later one after the script completes. Each turn ends with its own `ResultMessage` on the `query()` stream. Read the stream to its end and report the most recent message, since that one holds the outcome.

```python
info = {"result": None, "cost_usd": None}
async for msg in query(prompt=prompt, options=options):
    if isinstance(msg, ResultMessage):
        info["result"] = msg.result
        info["cost_usd"] = msg.total_cost_usd
```